**Q: Search-and-replace time for Claude Mythos 5 to 5.2. Is there just one model name to update?**

There's one, or two if you use the advisor tool. Confirm that your organization has access to Claude Mythos 5.2, then change the main model string (Python):

```python
model = "claude-mythos-5"  # Before
model = "claude-mythos-5-2"  # After
```

The advisor tool, which is in beta, pairs an executor model with an advisor model that has its own `model` value. When Claude Mythos 5.2 is the executor, set the advisor's `model` to `claude-mythos-5-2` or `claude-fable-5-2`. Those are the two advisors it works with, so update both names in the same change.